**Q: This is my first Zoom App. How does my code find out that someone just got moved into a breakout room, or from one room to another?**

Listen for `onBreakoutRoomChange`, the Zoom Apps SDK event that fires when a user moves between rooms. You subscribe by passing the event name and a handler function to `zoomSdk.addEventListener`. The breakout room guide in the Zoom plugin, a partner-built Claude plugin in `anthropics/knowledge-work-plugins`, starts its handler by logging the event:

```javascript
zoomSdk.addEventListener('onBreakoutRoomChange', async (event) => {
  console.log('Room changed:', event);
});
```

The move matters because each room has its own meeting UUID. The guide's example also lists `onBreakoutRoomChange` among the capabilities that it passes to `zoomSdk.config()` before adding the listener.